**Q: Do I need to feed Claude the contracts one PDF at a time?**

No. In Claude Cowork, put the week's executed contracts in the working folder and word the prompt so that it covers all of them, for instance by asking Claude to extract the ASC 606 fields "from every executed contract into the rev-rec intake sheet." Claude then works through the whole batch in one pass. The revenue recognition (rev-rec) intake sheet you get back covers the week's contracts together, so there's no need to run the request separately for each file.